**We trim old turns from long agent conversations. Which parts of an async tool call are we required to keep?**

It depends on whether the call has ended. An async call on the Claude Messages API is one that you first answered with a `tool_result` of `status: "running"`. The API reads the state of such a call only from the conversation, and two rules apply to `messages`.

While the call is running, keep the call and every result you have sent for it. Once the call has ended, keep the call and its first result for as long as `messages` contain any later result of that call. For example, if your trimmed history still includes a test run's final output, it must also include the original `run_tests` call and its first running result.